A vendor's site is being retired, and Adaeze, who runs IT for a logistics firm, wants Claude Tag sessions to stop reaching it. Her existing rule currently lets that traffic through.

The switch she needs is the `action` body parameter of Update Bundle Domain, a beta Claude API endpoint that edits a Bundle Domain (a Bundle's network rule). `action` determines the fate of the requests that the rule matches: `{"type": "allow"}` lets them through, while `{"type": "block"}` refuses them.

Sending the new action alone is not enough. Any change of `action` has to be accompanied by `ports`, `methods`, and `path_patterns`, which live inside `match`:

```json
{
  "action": {"type": "block"},
  "match": {"ports": null, "methods": null, "path_patterns": null}
}
```

Here null covers every port, method and path. If Adaeze later returns the rule to allow, `ports` cannot be null and needs actual numbers.